**Dropped streams on a continue request**

A continue request sends the new messages of a Claude API message thread (beta). When its stream breaks before `message_stop`, resend the identical request. The retry can fail with `thread_already_continued` or `thread_continue_in_flight`, because the server may have saved the response or still been generating it when the connection dropped. Then send your exact copy of the full conversation in a new create request, which is safe. The SDK thread helper doesn't make this retry. With a strict tool or a JSON output format, don't continue after a dropped stream; start a new thread.